Torn between two clouds, the developer of a trivia-question generator has prototypes on Claude Platform on AWS and on Claude Models on Google Cloud (Anthropic managed). One tiebreaker on the list is whether either lets the team stop prompts and replies from being stored.

This point does not break the tie, since both offer zero data retention (ZDR). ZDR keeps prompts and responses from being stored at rest after the API response is returned, except where needed to comply with law or combat misuse. On each platform it is available on request, so the team has to ask for it. For Claude Platform on AWS, the person to contact is the customer's Anthropic account representative, who handles enabling it. None of this extends to Amazon Bedrock or Claude Models on Google Cloud (Google managed), where the cloud provider is the data processor.